*My agent summarizes itself mid-request and carries straight on. I'd like the last few turns kept word for word, plus a reminder of the task rules, before it proceeds. Is there a hook for that?*

There is: `pause_after_compaction`, a boolean on the `compact_20260112` edit that drives threshold compaction in the Claude Messages API (beta header `compact-2026-01-12`). It defaults to `false`, which is why your response continues immediately from the compacted context. Switch it on:

```python
context_management={
    "edits": [{"type": "compact_20260112", "pause_after_compaction": True}]
}
```

That Python argument makes the API stop after generating the summary. You can then add content blocks, such as your preserved recent messages or an instruction-oriented message, and send another request to continue. A pause can also arrive with no summary written, so hold on to your original messages.